**Q: `/code-review` keeps going to the background. Any way to make it run in the foreground?**

In a Claude Code terminal session, the review normally runs as a background subagent. Three things put it in the foreground:

- Run it non-interactively, with the `-p` flag or the Agent SDK. Claude Code waits for a local review and includes the findings in the response.
- Set `CLAUDE_CODE_DISABLE_BACKGROUND_TASKS` to `1`. This also turns off other background task features, so its effect reaches beyond reviews.
- Run `/code-review` again while an earlier review is still in progress.

A foreground review edits your working tree during your own turn, so `/rewind` restores its `--fix` edits as usual.